An entry with an empty `name` and an empty `tags` map in the Claude Compliance API's chat listing may be a deleted chat, since deletion leaves both fields empty. The way to confirm it is the deletion timestamp, a date-time string that is null when no deletion is recorded. In the response of `GET /v1/compliance/apps/chats`, that timestamp is named `deleted_at`.